Anthropic's comparison of its models for knowledge work, dated November 12, 2026, gave each model a relative speed rating. Claude Haiku 5.5 was rated Fastest and Claude Sonnet 5.5 was rated Fast. Claude Opus 5.5 and Claude Fable 5.2 shared the rating Moderate. A note to the comparison added that on the Pro, Max, Ultra, and Team plans, a higher-priced model uses up a user's limits faster.